**Q: CLUE investigations: how long, and how many queries per session?**

Anthropic reported that work which would take hours of manual correlation runs in three to four minutes with CLUE (Claude Looks Up Evidence), the Claude-powered detection and response platform built by its Detection Platform Engineering team. Across investigations, CLUE averages 25 tool calls and nearly 11 queries per session. Anthropic says this is far more than an analyst could reasonably execute manually, and that it is done with higher precision. Each of those tool calls, which are how Claude reaches internal systems, would otherwise require opening a separate console or switching to a different interface.